Dev, a freelance illustrator who scripts his own export tools, tried to get rid of the words Claude Code rotates while it works. He supplied an empty list and was puzzled that "Baking" still appeared.

The Claude Code setting he edited is `spinnerVerbs`, an object with two fields: `verbs`, an array of strings, and `mode`. A `mode` of `"append"` adds his verbs to the built-in set, while `"replace"` shows only his verbs. There is one exception, and it explains his result: in `"replace"` mode with an empty `verbs` array, Claude Code keeps the built-in verbs.

To see only his own words, he lists at least one in a settings file:

```json
{
  "spinnerVerbs": {
    "mode": "replace",
    "verbs": ["Pondering", "Crafting"]
  }
}
```

Changing `"replace"` to `"append"` here would mix "Pondering" and "Crafting" in with the built-in verbs.